Tomás writes fiction after his day job and has a feeling that his conversations with Claude cluster late at night, in bursts before deadlines. He would like numbers to check the feeling against.

The "Your time with Claude" section of Claude's monthly recap provides them. It shows three headline stats: the most active day, the peak hour, and total conversations. Below those, a daily activity chart shows how conversations were spread across the period. The peak hour speaks to his late-night suspicion, and the chart shows whether the activity came in bursts.

To see it on the web or Claude Desktop, Tomás goes to Settings > Wellbeing and selects "View" under Reflect; on iOS or Android he taps "Reflect" in Settings. The recap needs memory on and is offered on Free, Pro, Max, and Ultra plans, not Team or Enterprise.